# **Send feedback** and `/feedback` in Code sessions

**Send feedback** appears in Code sessions of Claude Desktop on third-party (3P). It writes a report to a file and doesn't transmit that report to Anthropic. In Claude Desktop 20.3155.0 or later, both **Send feedback** and the `/feedback` command are removed from Code sessions when an administrator sets `disableNonessentialTelemetry`, the key that turns off product-usage analytics, to `true`.